When a workbook template already has its own look and conventions, an edit should leave them intact. The instruction to Claude for that case is to examine the existing format and style, reproduce them exactly, and never apply standardized formatting over established patterns. This "Preserve Existing Templates" rule, under which template conventions always override the skill's other guidelines, belongs to the `xlsx` skill of the Excel demo agent in Anthropic's claude-agent-sdk-demos repository.